The `config-guide` skill in Anthropic's claude-tag-troubleshoot plugin for Claude Code gives a reason for splitting @Claude's access into a read-only identity profile and a write identity profile: it limits blast radius. With write permissions bound only to the channels where Claude should be allowed to push or merge, the skill says, "a misconfigured or experimental channel can't accidentally write to production repos."